A paused scheduled deployment on a self-hosted Claude Managed Agents server signals trouble with something that it uses. The server pauses the deployment when a dependency, such as an environment or a vault, is archived or missing. A blocked MCP server host produces the same result. Recovery belongs to the deployment's creator, who fixes the error that the runs report and then unpauses the deployment so that it can start sessions again.